A streamed Claude API response in a Go program can keep going past 10 minutes, while an attempt at a non-streaming Messages request can't under default settings. The difference comes from the two per-attempt defaults in the Anthropic Go SDK. One is the 10-minute timeout on non-streaming Messages attempts. The other covers every request and belongs to the default HTTP client, which gives up if response headers haven't arrived within 10 minutes. A stream's overall duration falls under neither limit.